The tool server behind a catering company's menu agent demands a bearer token on every request. Its developer has considered stripping that check out, since she can't see where the agent would present the token.

The check can stay. An MCP tunnel, the research-preview Claude Platform feature she uses, carries traffic to the upstream MCP server but does not authenticate to it. For OAuth or a bearer token, Claude Managed Agents uses a credential saved in a vault.

In the Claude Console's Create session dialog box, she clicks **Connect** on the MCP server card and saves the credential. If the card shows **Needs vault** instead, she goes to **Credential vaults** and adds a vault holding a credential for the **Resolves to** URL, the server's address under the tunnel domain. A server that requires no authentication needs neither step, and both prompts can be ignored.